**The 45-second lifetime of a Managed Agents grant**

Forty-five seconds after issue is the longest that a workload authorization grant stays valid. This grant is the JWT that Anthropic signs so that a Claude Managed Agents agent can get an MCP access token from your authorization server, a beta feature offered on request. Anthropic records the moment of issue in `iat`, the start of validity in `nbf` and the end in `exp`. It also gives each grant a unique ID, stored in `jti`, which your server checks against grants it has already accepted.